**A teammate added a Claude Tag allow entry for the same API our credential covers. The API didn't complain, so it's harmless, right?**

It isn't harmless. The Claude Tag API (beta, Claude Enterprise organizations only) accepts an overlap between a credential and an allow entry, so the lack of an error tells you nothing about the effect. When both match one of Claude's requests, that request can lose its credential in some channels and go out without the authentication you configured.

The rule is to avoid adding an allow entry for the same requests that a credential covers. In your case, take out the entry your teammate added for those requests.